# Practice problems: writing `tools` arrays for the Claude API

Each problem describes an agent. Choose the Anthropic-provided tools, then check the answer. The JSON shows only the `tools` array.

**Problem 1.** A user wants recent published figures gathered from the web and turned into a table and a chart.

*Answer.* The request combines up-to-date information with nontrivial computation, which calls for the research agent pairing. Web search locates the data, and Claude writes Python through the code execution tool to process, tabulate or visualize it.

```json
{
  "tools": [
    { "type": "web_search_20260209", "name": "web_search" },
    { "type": "code_execution_20260521", "name": "code_execution" }
  ]
}
```

**Problem 2.** A user wants exact passages from several long articles.

*Answer.* Use cite-then-fetch, which pairs web search with web fetch. Snippets cannot fully capture long-form content, and web fetch pulls the complete page so that Claude can cite specific passages. Claude reviews the snippets and fetches only the two or three results that look relevant, so nothing is fetched wholesale at the start.

```json
{
  "tools": [
    { "type": "web_search_20260209", "name": "web_search" },
    { "type": "web_fetch_20260209", "name": "web_fetch" }
  ]
}
```

**Problem 3.** A project assistant must keep track of decisions from earlier sessions.

*Answer.* Add `{ "type": "memory_20250818", "name": "memory" }` next to the assistant's other tools in one array. The memory tool persists state across conversations, which also serves a support agent recalling a customer's earlier issues.

**Problem 4.** True or false: adding memory changes how web fetch behaves.

*Answer.* False. Memory is orthogonal to the other tools. It is a place where Claude writes facts down and retrieves them later, so they are not lost when the context window resets.